Knowing what to build is the problem addressed by the "listen first" method, as presented in a Code with Claude session description on claude.com. The example given is a product in which each feature can be followed back to a recorded conversation with a domain expert. By the description's account, this holds for every feature. The product is CrossBeam, an AI system for permit review.